Kenji's build machines already keep a login for the artifact server in a `.netrc` file. Now that Claude Code sessions run there behind a company gateway, he wonders whether downloads will still authenticate or whether he must set up something new.

The self-hosted Agent Proxy lets that login through under specific conditions. A program in a session can send a sign-in it can read, such as a `.netrc` entry or a command-line tool's token, to an allowed HTTPS host. When no saved credential, one the proxy adds to requests itself, is added for that host, the proxy forwards the sign-in. It forwards a session's own `Authorization` header only to the request's own host. Kenji's server must be an allowed host reached over HTTPS, because the proxy removes the header on plain HTTP, on some Anthropic and GitHub hosts, and when `Authorization` is stripped.